**Claude Tag: accounts and billing in channels**

Claude Tag doesn't require a Claude account, by default, for a person who tags `@Claude` in a Slack channel. The work Claude does there bills to the organization. An admin can narrow this default by restricting who can invoke Claude, so not every member of a channel is necessarily able to use it. The rule covers channels; a one-to-one DM with Claude runs on the user's own claude.ai account.